**Growing Claude use beyond the pilot**

Once a nonprofit has its first users and early wins, the work shifts to spreading Claude further and integrating it. That means spotlighting use cases on a weekly schedule, regularly telling success stories inside the organization, turning on suitable connectors and capabilities in admin settings, and following activity through surveys and the usage analytics dashboard. The Claude for nonprofits admin guide names this third stage Acceleration.